More than 195 million patients globally check lab results, book appointments and communicate with their doctors through MyChart, among other tasks. The company that makes MyChart is Epic, a healthcare technology firm. On Anthropic's customer site, Epic appears as a Claude Code customer, with its industry listed as healthcare, its size as large and its location as North America.